**Errors from the Claude API's Delete File endpoint**

*Q: What failures should I handle when deleting files with the Claude API?*

A: Plan for two groups. The Delete File endpoint (`DELETE /v1/files/{file_id}`) has four specific error codes, and every one of them arrives with HTTP status 400:

- `claude_code_key_creator_not_member`
- `cmek_key_disabled`
- `cmek_key_network_blocked`
- `organization_on_hold`

The second group is the general HTTP errors, which any Claude API method can return, Delete File included. Because the four specific codes share status 400, the status alone cannot tell them apart. Read `error.details.error_code` in the response body to see which one you received, and keep a fallback branch in your handler for the general HTTP errors.